Inside `local-agent-mode-sessions`, the folder on a computer that stores files from Claude Cowork's retired Dispatch beta, the data is three levels down. Open the folder named with the account ID, then the one named with the organization ID, then `agent`. Memory notes are in `memory`. Chat logs are raw files in folders whose names start with `local_ditto_`. Copy the files out instead of moving or deleting them. The list of scheduled tasks usually isn't in this folder.